Sofia coordinates new hires for an engineering department. Before each intake she messages team leads one by one to ask whether their Claude Code starter guides have been written, revised or taken down.

A query to the Claude Compliance API activity feed gives her the same answer. The `claude_code_team_onboarding_guide_updated` activity records that a Claude Code team onboarding guide was created, updated or deleted:

```
GET /v1/compliance/activities?activity_types[]=claude_code_team_onboarding_guide_updated
```

Although the type name ends in `_updated`, it covers all three events. The required `action` field gives the state change: `"created"`, `"updated"`, `"deleted"` or `"unspecified"`. A report for Sofia can sort the records by `action` and show the required `actor` beside each one, with a fallback row for `"unspecified"`.